**How to Start a Month-End Close with the close-month Skill**

These steps apply to close-month, a skill in Anthropic's small-business plugin (GitHub repository anthropics/knowledge-work-plugins) that reconciles the books, refreshes the cash forecast and publishes a close packet.

1. **Connect a ledger.** The skill requires one of MYOB, NetSuite, QuickBooks, Xero or Zoho Books, and none of them is preferred over the others. When no ledger is reachable, the skill tells Claude to stop, say by category what is missing, and offer the CSV path from the month-end-prep skill instead of a partial packet. When two ledgers are connected, Claude is told to ask which one holds the books being closed and to name it in the packet.

2. **Add optional tools if you have them.** Gusto, PayPal, Ramp, Shopify, Square and Stripe are used when connected. Otherwise the skill falls back to statement or CSV uploads.

3. **Ask in plain words.** The trigger phrases are "close the month," "month-end," "close the books," "reconcile," and "send the close packet to my accountant." Asking why revenue or margin moved last month also starts it. A request for only the reconciliation and its flags, with no forecast refresh and no packet distribution, goes directly to month-end-prep.

4. **Set the two arguments if the defaults don't fit.**

| Argument | Accepts | Default |
|---|---|---|
| `--month` | a month as `YYYY-MM` | previous calendar month |
| `--save-to` | `files` (Drive / OneDrive), `desktop`, or `both` | `files` |